Future sessions of a long-running Claude Code agent read the handoff note cold, so the note has to be brought up to date whenever an item is completed. An update means checking off finished work, adding what was learned and noting the next step. Claude gets this instruction from the example CLAUDE.md in Anthropic's GitHub repository anthropics/cwc-long-running-agents, and the note in question is the file `PROGRESS.md`.